**Design note: a warehouse table for Claude Code Analytics API data**

**Goal.** Load daily results from the Claude Code Analytics API (Admin API, Claude API) into a table that supports productivity dashboards.

**Key columns.** We store one row per record and keep all seven dimensions: `date`, `actor`, `organization_id`, `customer_type`, `terminal_type`, `subscription_type` and `is_remote`. The `date` value arrives as an RFC 3339 timestamp in UTC, for instance `2025-09-08T00:00:00Z`, and `organization_id` is a UUID. The `subscription_type` column must allow nulls.

**Environment columns.** `terminal_type` tells us where Claude Code was run, with examples including `vscode`, `iTerm.app` and `tmux`. Those are examples rather than a full list, so we use a text column. `is_remote` is a boolean that separates remote Claude Code sessions (`true`) from local sessions (`false`).

**Productivity columns.** From `core_metrics` we take five numbers:

| Field | Meaning |
| --- | --- |
| `num_sessions` | Distinct sessions the actor (user or API key) initiated |
| `lines_of_code.added` | Lines Claude Code added over all files |
| `lines_of_code.removed` | Lines Claude Code removed over all files |
| `commits_by_claude_code` | Git commits made with Claude Code's commit functionality |
| `pull_requests_by_claude_code` | Pull requests made with Claude Code's PR functionality |

**Tool columns.** `tool_actions` yields eight counts: `accepted` and `rejected` proposals for each of `edit_tool`, `multi_edit_tool`, `write_tool` and `notebook_edit_tool`, representing Edit, MultiEdit, Write and NotebookEdit. We keep raw counts and compute rates at query time, because counts can be summed across rows.

**Loading.** The loader passes each response's `next_page` cursor as `page` until `has_more` is `false`. The cursor records the last record's position and stays stable while new data arrives. A pagination session also keeps one consistent data boundary, so paging itself causes no gaps or duplicates.